A time savings of 10-15% on every customer contact is one of the headline results in an Anthropic case study about AI-assisted customer support. The number was reported by businesses like Orbit. The tool behind those reported savings is Amazon Q in Connect, Amazon Connect's customer service assistant, which uses Claude to help agents and end-customers.